**Briefing: release status of the features in the Building blocks workshop**

The README for the Building blocks code-along in Anthropic's `anthropics/cwc-workshops` repository states, for each Claude developer platform feature it demonstrates, whether the feature is generally available or in beta. The statuses below are that README's, and the workshop materials are not maintained.

| Feature | Status | Beta identifier |
|---|---|---|
| Code execution | Generally available | None |
| Files API | Beta | `files-api-2025-04-14` |
| Programmatic tool calling | Generally available | None |
| Advisor tool | Beta | `advisor-tool-2026-03-01` |
| Task budgets | Beta | `task-budgets-2026-03-13` |

**Mixed status in one program.** The file `01_code_execution.py` uses two features together. Code execution, in which Anthropic runs code that Claude writes, is generally available, while the Files API is in beta.

**A version requirement.** Programmatic tool calling lets Claude call a developer's tool from sandbox code. It is generally available, with one condition: the same request needs a code execution tool of version `20260120` or later.

**A model pairing rule.** The advisor tool is a server tool through which the executor, meaning the model on the request, consults an advisor model mid-turn without a second request. The executor has to sit at or below the advisor. In `04_advisor.py`, Haiku 5.5 is the executor and its `advisor` tool is backed by Opus 5.5. Haiku 5.5 consults at the judgment call and then writes the plan itself. The README suggests `claude-sonnet-5-5` as another executor to try.

**A feature shown only as a comment.** Task budgets have no program of their own among the six. They appear in a comment at the bottom of `05_effort.py`, and the README describes them as the same idea as effort, applied to a whole agent loop.